**Q: Plugin disabled in my user settings, still loading. Where does Claude Code show what's overriding me?**

Two commands report it: `/plugin` and `claude plugin list`.

```
claude plugin list
```

For a plugin that you disabled in `~/.claude/settings.json` but that Claude Code loads anyway, both commands display `Disabled in ~/.claude/settings.json but still loads`, together with the settings source that re-enabled the plugin. That source might be your organization's managed settings, the policy administrators deliver to each machine, where an `enabledPlugins` entry can force-enable a plugin. A managed entry is only one possible cause, so read the source that Claude Code names before deciding whom to ask.